**Recording diagnostics without breaking a Kotlin MCP server**

Developers who need log messages from a Kotlin Model Context Protocol (MCP) server have two recommended places to send them: the standard error stream (stderr) or files. Standard output is a harmful destination when the server runs over STDIO, since writes there damage the JSON-RPC messages. The best practice for Kotlin is to pick a logging library that targets stderr or files and to use it in place of `println()`.